**Q: Any actual numbers on how much a zoom tool helps Claude with close chart lines?**

Yes. The Claude Cookbook zoom-tool recipe recorded runs on a near-tie contrast tuned for claude-fable-5. The question was whether Widget-A or Widget-E had the higher value at month 48, where the two lines sit about 8 pixels apart next to a real crossing.

Without the tool, the model confidently picked the wrong line in 36 of 40 recorded runs. With a zoom tool, which crops a requested region from the full-resolution image and returns it magnified, the model zoomed in repeatedly, each crop tighter than the last, and was right in 40 of 40.

Those figures describe one demonstration question tuned for that model. Smaller models missed it much more often even with the tool, and claude-sonnet-5 was correct only once in 10 attempts.